Before each request, a freelancer's invoicing-and-scheduling helper runs a script that fetches the names of all actions on a hosted calendar service and writes an "on" entry for each. The intent is simply to give Claude everything the service offers.

That script can go. With the MCP connector, the beta Messages API feature for remote Model Context Protocol (MCP) servers, a toolset containing only its two required fields enables all of a server's tools with default configuration:

```json
{
  "type": "mcp_toolset",
  "mcp_server_name": "google-calendar-mcp"
}
```

The object belongs in the request's `tools` array, and the name has to match a server defined in `mcp_servers`. With `default_config` and `configs` omitted, system defaults apply: `enabled` is `true` and `defer_loading` is `false`. "All tools" includes any write or destructive ones that the server exposes, and disabling those is recommended for a read-only assistant.